Claude Sonnet is the starting model on some Claude plans and in some organizations. A user whose default is Sonnet should begin there. If a result falls short, the first move is to raise effort, the setting in the model menu that signals how hard the model should work. Switching to a more capable model, such as Opus where the plan includes it, comes next, and only if the result still falls short at the higher effort.